**Q: I'm new to this plugin. When Claude for Manufacturing can't reach the dashboard, I figured the records just wouldn't show up anywhere in the reply. True?**

A: No. The live-dashboard rules have every run show its records in the reply, whether or not they were stored. That lets you check the numbers, and it means a fallback run, one that hands over the page in the conversation instead of publishing it, still says what would have been written. The records appear as the summary table defined in the plugin's `replies.md`, with the key and the `data_complete` field shown by those names. They are never shown as a raw YAML block.